**Custom Agent Skills in claude.ai**

claude.ai installs a custom Agent Skill from a zip upload. An Agent Skill is a folder of instructions, scripts and resources built around a SKILL.md file, which an agent discovers and loads on demand for specialized work. The zip upload is the claude.ai method in particular: Claude Code uses a folder placed in a skills directory, and the Claude API uses the Skills API. Anthropic's guide on how to create custom skills in claude.ai gives more detail.